**My Claude agent should run at 8 PM New York time all year. Do I have to edit the cron twice a year when the clocks change?**

No edits are needed. Scheduled deployments in Claude Managed Agents (beta), which start agent sessions on a cron schedule, match the literal wall-clock time in the timezone you configure. With the schedule below, the deployment fires at 8:00 PM local time whether New York is on EST or EDT:

```json
{
  "type": "cron",
  "expression": "0 20 * * *",
  "timezone": "America/New_York"
}
```

The local hour stays fixed across daylight saving time. Separately from that, actual execution gets a small jitter to spread load: up to 15 percent of the interval between runs, at least 5 seconds and at most 9 minutes.